**My Windows app on the Zoom Video SDK says transcription isn't available. What's going on, and how should I guard against it?**

According to the Windows Video SDK live transcription guide in the partner-built Zoom plugin (anthropics/knowledge-work-plugins repository), the cause is that the feature isn't enabled for the session. The guide's fix is to ask the transcription helper whether it can start before starting it:

```cpp
if (helper->canStartLiveTranscription()) {
    helper->startLiveTranscription();
}
```

Here `helper` is the live transcription helper, which the guide's example obtains with `getLiveTranscriptionHelper()` on the SDK object. The guide's prerequisites are that live transcription is enabled for the session and that you have a valid Zoom account with the transcription feature.